**The PNG that Claude plotted isn't embedded in the API response, just an ID. How do I get the actual bytes with the right filename?**

Download it through the Files API. Files that Claude's code execution tool saves to its output directory come back as IDs in the tool result, and the Python SDK turns an ID into a local file with three calls. `retrieve_metadata` supplies the filename, `download` fetches the content, and `write_to_file` saves it:

```python
import anthropic

client = anthropic.Anthropic()

def save_generated_file(file_id):
    file_metadata = client.files.retrieve_metadata(file_id)
    file_content = client.files.download(file_id)
    file_content.write_to_file(file_metadata.filename)
```

Call the function once for each `file_id`. On the Claude API, supported image, video, and audio formats such as PNG carry C2PA Content Credentials when downloaded, a signed manifest adding a few kilobytes, so size and checksum differ from the container's copy.